Naming the target website in the prompt, as in "navigate to Anthropic.com and search for x", is the recommended way to avoid CAPTCHAs in Anthropic's browser automation example for Claude. The advice exists because searches on Google.com run into CAPTCHAs with the current Playwright implementation. It appears among the usage notes of the Browser Automation Demo with Claude, the `browser-use-demo` project in the `claude-quickstarts` repository.